`@zoom/videosdk-zoom-ui-toolkit` is the npm package name of the Zoom Video SDK UI Toolkit, Zoom's pre-built video interface for web applications. The Zoom plugin's pre-built video UI guide lists further resources for it: a live demo at sdk.zoom.com/videosdk-uitoolkit and official docs at developers.zoom.us/docs/video-sdk/web/ui-toolkit/. Zoom also has sample apps on GitHub for four setups, namely React, Vue.js, Angular and plain JavaScript, such as github.com/zoom/videosdk-zoom-ui-toolkit-react-sample.